**Q: Am I right that with the iubenda plugin I can just tell Claude in ordinary words how the cookie banner should look, and revise things later?**

Yes on both counts. The iubenda plugin for Claude lets you configure your cookie consent banner in plain language, and it covers three aspects: position, colors, and consent behavior. You could, for example, describe where the banner should sit and which colors it should use.

Later revisions are covered as well. The plugin lets you update your documents whenever your site changes. The documents it generates are a privacy policy, a cookie policy, and terms and conditions for a website or app.